An automotive supplier's staff use Claude through a Claude Enterprise (claude.ai) organization. A systems administrator copies a colleague's script, written for a Claude Console organization, that syncs members, workspaces and API keys, and wonders how much of it will carry over.

Only part of it will. A Claude Enterprise organization calls the Admin API with an **Enterprise Admin API key**, created in claude.ai rather than in the Console. Of the core Admin API resources, three apply: members, invites and organization info (`/v1/organizations/me`). The script's workspace and API-key sections should be dropped, and the member calls should follow the User management samples for Enterprise.

If the administrator also wants usage and cost figures, the Usage and Cost Analytics API is available to Enterprise organizations. It is in beta and takes a key with the `read:analytics` scope.